A fraud investigator opens the reference database hoping to read a paragraph from a billing policy manual, and finds no table that holds it. In the fraud-detection skill of Anthropic's anthropics/healthcare repository, that absence is by design.

The DuckDB file `reference.duckdb` holds only keyed tables that detectors join against, keyed on things like HCPCS, NPI, ICD-10 and county. Un-keyed prose, such as the NCCI manual and MLN articles, gets no DuckDB table, since nothing queries it by key.

Those documents live on the filesystem. `fetch-reference.js` downloads each PDF with curl and converts it with `pdftotext -layout` into `policy/<name>.txt`. The files stay on disk as `policy/*.{pdf,txt}`. Prompts for the adjudicate stage, where Claude weighs the judgment calls that a rule engine can't make, cite them by name. The investigator can read the paragraph in the `policy` folder.